`message_stop` is sent once, at the end of a Claude Messages API stream, and signals that the message is complete. Its counterpart `message_start` is also sent once, at the beginning, and carries the message's metadata. The TypeScript SDK code below reacts to both, where `stream` was created by `client.messages.stream({...})`.

```typescript
for await (const event of stream) {
  if (event.type === "message_start") console.log("reply began");
  if (event.type === "message_stop") console.log("reply complete");
}
```